`response.content` is what a Claude Fable 5.1 tool loop stores as the assistant turn, whole and unmodified, with its thinking blocks included. In the Anthropic Python SDK, the body of the loop appends it and then checks why the model stopped:

```python
messages.append({"role": "assistant", "content": response.content})
if response.stop_reason != "tool_use":
    break
```

A `stop_reason` of `"tool_use"` keeps the loop running so the client can answer the tool calls. Any other value ends it, and by that point the final assistant turn is already in `messages`.